Anthropic's post "Preparing your security program for AI-accelerated offense" stated that publicly available AI models below the level of Claude Mythos Preview, which it called "sub-Mythos-level models," could already find serious vulnerabilities that traditional reviews had missed for long periods of time. The post added that the effect works both ways: attackers can use AI to move faster, and so can defenders who adopt AI tools to secure themselves.